**My thinking blocks come back blank on Claude Opus 5.6 in PHP. Is the SDK broken?**

No, that is the default behavior. The thinking configuration has a `display` setting that determines whether the response carries readable thinking text. It defaults to omitted on Claude Fable 5, 5.1 and 5.2, Claude Mythos 5, 5.1 and 5.2, Claude Opus 4.7 and later, and Claude Sonnet 5 and later. Claude Opus 5.6 is in that range, so `$block->thinking` is empty until you opt in. With the Anthropic PHP SDK, add `display` inside the `thinking:` array:

```php
$message = $client->messages->create(
    model: 'claude-opus-5-6',
    maxTokens: 16000,
    thinking: ['type' => 'adaptive', 'display' => 'summarized'],
    messages: [['role' => 'user', 'content' => 'Solve: 27 * 453']],
);
```